AWS Serverless, a plugin in the Claude plugin marketplace, supports four kinds of work on serverless projects. It scaffolds new projects with SAM CLI and CDK, two AWS tools. It helps design event-driven architectures. It handles deployments to multiple environments. It also supports setting up CI/CD pipelines, meaning pipelines for continuous integration and delivery.